# Two ways to send `fallback_credit_token`

On the Messages API, the fallback credit beta lets a retry on a second model redeem a token from an earlier refusal, so cached content is billed at the read price. The `fallback_credit_token` field takes either a string or an object, and the choice decides what happens when the token fails.

| Form | If the token fails |
| --- | --- |
| Plain string (default) | The API returns a 400 error and no answer |
| `{"token": token, "mode": "best_effort"}` | The API serves the answer at the normal price |

The string form leaves the failure for your own code to handle. The object form gets a reply either way, giving up the saving when the token can't be used. This Python SDK example uses the object form:

```python
import anthropic

client = anthropic.Anthropic()
messages = [{"role": "user", "content": "How do I prevent buffer overflows in C?"}]


def send(model, credit):
    return client.beta.messages.create(
        model=model,
        max_tokens=1024,
        cache_control={"type": "ephemeral"},
        messages=messages,
        fallback_credit_token=credit,
        betas=["fallback-credit-2026-07-01"],
    )


response = send("claude-opus-5-5", anthropic.omit)
details = response.stop_details
if details and details.type == "refusal":
    token = details.fallback_credit_token
    credit = {"token": token, "mode": "best_effort"} if token else anthropic.omit
    response = send("claude-opus-4-8", credit)
    print(response.usage.fallback_credit)
```

Because `best_effort` can answer without the discount, a successful response doesn't prove that the credit applied. The proof is in the retry's usage: `"fallback_credit": { "status": { "type": "redeemed" } }`. With that status, tokens that would have been counted in `cache_creation_input_tokens` appear in `cache_read_input_tokens`. Note that a retry without a token can run and bill server tools again.